On Claude Sonnet 5.5 and Claude Haiku 5.5, a mid-conversation system message is the wrong carrier for a user's words. Training against prompt injection through tool results means these models can treat a system message placed right after a tool result as untrusted and ignore it. Use this layout:

```
user:   tool_result, tool_result, text (the user's words)
system: harness notice, such as a reminder
```

The `text` block follows the last `tool_result` within the same `user` message. Harness notices get their own system message after it, and a notice never shares a block with what the user said.